# Memo to a new teammate: our cloud platform clients for Claude

You will maintain code that reaches Claude through the SDKs' platform clients, the classes built for AWS, Bedrock, Foundry, Vertex and Google Cloud. On the SDK releases for API version `2026-10-21`, they don't behave alike across languages.

Start with TypeScript v1. The core client rejects conflicts with a `TypeError`: `new Anthropic({ apiKey, credentials })` throws, where v0 used the key and disregarded `credentials`. Write `new Anthropic({ credentials })` when the credentials object is what you want. The platform clients add a different check. The AWS, Bedrock and Foundry clients and `AnthropicVertex` throw an `AnthropicError` when given a credential option that they don't authenticate with. `AnthropicGoogleCloud` already worked that way.

Two more TypeScript points concern AWS. If the AWS or Bedrock client should sign with AWS credentials, pass `apiKey: null`, which clears the key in v1. If you find code reading `client.authToken` on an `AnthropicBedrock` client to get its key, change it to `client.apiKey`, the property that v1 uses.

Python v2 is more lenient in one spot. Handing `AnthropicAWS` both `api_key` and `auth_token` produces no error, and the key is what gets sent.

Ruby's difference is about middleware, the per-request hook that can rewrite headers. Suppose a proxy reads `x-api-key` and you have a lambda named `send_x_api_key` that moves the key there from `authorization`. `Anthropic::AWSClient` can't take it as a `middleware:` argument. Attach it to each request as `request_options: {middleware: send_x_api_key}`.